`compare.py` prints the results of the as-tool example run in anthropics/single-agent-loop-kit. Run it from `examples/support-desk`:

```bash
python3 ../../skill/scripts/compare.py example-run/as-tool/results baseline v1
```

This command compares the two full runs: the baseline, and v1 with `diagnostics` called as a tool. Replacing the variant names `baseline v1` with `baseline-t01-t10 v1-t01-t10` compares the four extra reps of tasks t01 and t10 instead.